Two checks explain most of what can block key creation for Claude's Compliance API in claude.ai. Is the signed-in user the primary owner or an organization owner? Has the Compliance API been enabled for the organization? A "no" to either accounts for an **API** page that is missing from **Organization settings**, or for compliance scopes that cannot be selected. Both answers must be "yes" before a Compliance Access Key can be created there.